After a database mishap, the maker of a bedtime-story generator loses a week of saved stories and hopes that Anthropic kept copies of the prompts and replies sent through the Claude API.

That isn't something to count on. Conversation content on the Claude API, meaning the customer's prompts and Claude's outputs, is not retained by default. Anthropic keeps only what is technically necessary for a feature to work, so an app that wants a history of its stories should save them in its own storage.

There is one exception to the default. The models that Anthropic designates as Covered Models require 30-day retention, unless the organization qualifies to use them with zero data retention (ZDR). When describing how the story generator handles data, the developer checks whether the model it calls is a Covered Model and, if so, whether the organization qualifies to use it with ZDR.